**I work with financial advisors and someone mentioned a J.P. Morgan tax tool inside Claude. What is that?**

It is a connector from J.P. Morgan Asset Management that brings 55ip's ActiveTax Technology® into Claude for Financial Advisors. The connector puts tax-aware portfolio transition analysis into advisors' daily work. Anthropic's article of November 9, 2026 on JPMorganChase's use of Claude said that J.P. Morgan Asset Management had announced the connector in the previous month.